**Worked Example: The Life of One Message Thread**

This example follows an agent loop that uses message threads, the Claude API feature Anthropic released in public beta on November 2, 2026. Anthropic's stated purpose for the feature is to let long conversations and agent loops send smaller requests and get a lower time to first token, meaning a shorter wait before the response begins. The clock times below are illustrative.

- **10:00.** The agent sends its first request. It contains the full conversation so far, and it starts a thread.
- **10:02.** The agent has new messages to add. Its second request holds only those messages plus the ID of the response it received from the 10:00 request.
- **10:04.** A third request follows the same pattern, carrying the latest messages and the ID of the response to the 10:02 request. The agent then sends nothing more.
- **10:09.** Five minutes have passed since the last request, so the thread expires. Expiry is counted from the most recent request, which here is the one at 10:04.
- **By 11:04.** Taking 10:04 as the thread's last use, the thread has been deleted, because deletion happens within 1 hour of last use.

Two separate limits appear in this sequence: expiry 5 minutes after the last request, and deletion within 1 hour of the last use. Only the first request in the thread carried the complete conversation.